Fatima maintains a nightly script that calls `claude -p` on a build machine configured with a proxy. Her Claude Code setup includes an HTTP hook, a hook that calls a web address, aimed at a small logging service on localhost. Some mornings the log was empty because the service had crashed, and she learned this only by comparing timestamps.

Claude Code 2.1.359, dated January 5, 2027, added a signal she can capture. When `claude -p` can't reach an HTTP hook on localhost that skips your proxy, it writes a warning on stderr. Because the message goes to stderr, Fatima should save that stream in her script:

```bash
claude -p "Summarize today's test failures" 2> claude-warnings.log
```

The warning applies to `claude -p` runs and to localhost HTTP hooks that bypass the proxy.